**I keep grepping for `request completed` with `-c tunnel-client` and get nothing. Same log for everything, isn't it?**

No, the two MCP tunnel checks on Kubernetes read different containers. Both start from `kubectl -n mcp-tunnel logs -l app.kubernetes.io/component=gateway` with `--prefix --tail=-1`. The connection check reads `tunnel-client`:

```bash
kubectl -n mcp-tunnel logs -l app.kubernetes.io/component=gateway -c tunnel-client --prefix --tail=-1 |
  grep -E "relay authenticated|at capacity"
```

The tool-call check reads `mcp-proxy`, the stack's proxy:

```bash
kubectl -n mcp-tunnel logs -l app.kubernetes.io/component=gateway \
  -c mcp-proxy --prefix --tail=-1 --since=2m | grep "request completed"
```

The second command uses `--since=2m`, so run it within 2 minutes of the moment that a member of your Claude Enterprise organization asks Claude to use one of the connector's tools.